A woman who sells hand-poured candles on Etsy spends her evenings on the parts of the business that have nothing to do with wax. She rewrites product titles, guesses at which words shoppers type into the search box, and keeps her shop in order. She wants to know whether a tool exists that covers this kind of work.

MakeBox for Etsy is a plugin listed in the Claude plugin marketplace on claude.com, and it is made for Etsy sellers. Its listing names four areas: Etsy SEO (search engine optimization, the work of making items easier to find in search), listing creation, keyword research and shop management. These match her chores. To start, she installs the plugin and then signs in to MakeBox once. Her Etsy shop is connected in MakeBox, never through the plugin.